A fresh Claude Code session can continue existing work without the conversation that produced it if it has a handoff document to work from. Writing that document, or updating one, is the job of an item meant for use when the long-session hook says context is large or before a plan is executed. In the Long Session plugin, listed on the Claude marketplace, that item is named "handoff".